**`roles/claude.admin` versus `roles/claude.user` for a worker**

`roles/claude.admin` lets a self-hosted Claude Managed Agents (beta) worker operate on Claude Models on Google Cloud (Anthropic managed), but it adds organization-level access. `roles/claude.user` on the project is the role that the worker needs. In both cases the worker, the process that claims work and runs tools on your infrastructure, authenticates with Google Cloud credentials. Console-generated environment keys don't work on this platform.